**Worked Example: Reviewing a Draft Against the `k12-lesson-differentiation` Science Rules**

Suppose a draft science plan and its worksheets are checked against the template in Anthropic's `k12-lesson-differentiation` skill. Five problems turn up.

**1. The tiered phase shows three paragraphs labeled Below, At and Above.** The skill requires one "ALL STUDENTS" sentence on the shared phenomenon and materials, then a single `table` block with columns Below (Group A), At (Group B) and Above (Group C). Its rows are "Students do" (fragments, 25 words per cell at most) and "Worksheet tasks" (40 words at most).

**2. The Below cell lists a support available "on request".** That support is not printed, so it cannot be named. The skill tells Claude to write the "Worksheet tasks" row last, going down each tier's final worksheet and naming the printed items in order without restating their text: investigation and CER (claim, evidence, reasoning) tasks with their scaffolds, tier-only add-ons, exit ticket, "If you finish early" task and Reflect prompt. Copying a neighboring tier's cell is also barred.

**3. The mid-lesson checkpoint says "Circulate and observe."** This fails. The checkpoint has to fall in the investigation or sense-making phase and name a specific trigger or artifact.

**4. The exit ticket has only the labels Got it, Almost there and Needs re-teaching.** Bare labels fail too. Each needs criteria tied to this lesson's Performance Expectation, as in the skill's "Almost there" example: "claim and evidence present but reasoning does not connect to the DCI" (the disciplinary core idea).

**5. A worksheet organizer is titled "CER".** On printed student pages, "CER" and "sensemaking" are teacher terms and never serve as labels. The organizer should read "Claim / Evidence / Reasoning", and the sensemaking frame should be introduced as "Check your thinking".